The Zoom plugin's pre-submission checklist for Zoom App Marketplace review, in its Marketplace Publishing & ISV Guide, includes three items about how the app works. The deauthorization webhook, which receives the event sent when a customer uninstalls the app, must handle cleanup. The OAuth flow must complete successfully. Error handling must be user-friendly. The plugin is partner-built and lives in Anthropic's knowledge-work-plugins GitHub repository.